Transactions, balances and financial statements are the three topics on which one finance plugin in the Claude plugin marketplace promises instant answers. A user who wants to ask Claude about a balance or a transaction, for example, fits the use that its listing describes. The plugin making this claim is Digits, which supplies a user's Digits financials to Claude as live data.